Vault credential background refresh is a capability of Claude Managed Agents, the fully managed harness for running Claude as an autonomous agent, which launched in beta. Vaults hold credentials used for authentication, and this capability refreshes a vault credential in the background. Support was added on May 6, 2026, for credentials of type `mcp_oauth`.